Claude Tag's update of August 13, 2026 made Claude roughly 30% better at determining when, and when not, to respond proactively in Slack, according to Anthropic. Claude Tag is the product that adds Claude to a Slack channel, and a proactive response is one that Claude gives without being @-mentioned. Anthropic credits the improvement to Claude using channel-wide context, its memory and users' standing instructions.